**`requires_action` and ending a Managed Agents loop**

`requires_action` is a stop reason type on the Claude Managed Agents `session.status_idle` event, and it means the session is waiting on the client. A custom-tool streaming loop keeps reading in that case and breaks on idle only when `event.stop_reason.type` is something else. With the Anthropic Python SDK's beta stream, a guarded `case` expresses this:

```python
match event.type:
    case "session.status_idle" if event.stop_reason.type != "requires_action":
        break
```